# Worked tally: four requests against a cap of two advisor calls

A research agent on the Messages API runs `claude-sonnet-5` as its executor, the model that does the work, and gives it the advisor tool (beta, header `advisor-tool-2026-03-01`) for consulting a stronger model. The agent also has tools that the application runs itself.

```json
{
  "type": "advisor_20260301",
  "name": "advisor",
  "model": "claude-opus-5-6",
  "max_uses": 2,
  "max_tokens": 2048
}
```

`max_uses` is an integer limit on advisor calls per turn, and omitting it means no limit. Suppose that the executor tries to consult the advisor once in each request:

| Request | What it sends | Same turn? | Outcome of the advisor call |
| --- | --- | --- | --- |
| 1 | A user question | Starts the turn | Advice (1 of 2) |
| 2 | A last message with only `tool_result` blocks | Yes | Advice (2 of 2) |
| 3 | A resume after `pause_turn` | Yes | Error |
| 4 | A last message with only `tool_result` blocks | Yes | Error |

Requests 2 through 4 extend the turn, so the calls already made are carried forward. Each refused call yields an `advisor_tool_result_error` whose `error_code` is `"max_uses_exceeded"`. The executor keeps working without new advice.

The tally differs under Resumable Messages, which are in beta. When a turn is resumed with a resumption token, the cap is applied request by request, and the turn's total can exceed two.

The other number in the definition limits size instead of count. `max_tokens` bounds what the advisor produces in each call, thinking and text together, here 2048 tokens. Its lowest allowed value is 1024, and when it is absent the advisor model's own output cap applies. Managed Agents, where the advisor is set in the agent's `multiagent` block, offers neither option.